**Added a connector after onboarding ai-governance-legal. I assume I can refresh without redoing the whole interview?**

Yes. Run the cold-start-interview skill with its integration flag:

```
/ai-governance-legal:cold-start-interview --check-integrations
```

This re-scans the available MCP connectors and refreshes the `## Available integrations` table in the plugin config without repeating the full interview.

That table is first created during onboarding. Once the interview has checked connectors, the skill tells Claude to write a `## Who's using this` section and an `## Available integrations` section into the plugin config, immediately after the first section. It also has Claude merge the work-product-header logic, which decides the header placed on outputs according to whether a lawyer or non-lawyer uses the plugin, into the existing `## Outputs` section.